**Code review: onboarding script for Claude Code on Google Cloud (Google managed)**

The team uses Claude Models on Google Cloud (Google managed), in which Google operates Claude as part of Agent Platform. The submitted script was meant for every new developer to run:

```bash
gcloud auth login
gcloud config set project YOUR-PROJECT-ID
gcloud services enable aiplatform.googleapis.com
gcloud projects add-iam-policy-binding PROJECT_ID --member=you@example.com --role=roles/aiplatform.user
```

**Line 1.** This signs in the gcloud CLI only, as `gcloud init` would. Claude Code uses Application Default Credentials when it calls Claude, and those are a different sign-in. Add `gcloud auth application-default login` for each person.

**Lines 2 and 3.** Together these correctly turn on the Agent Platform API: set the project, then enable `aiplatform.googleapis.com`. Enabling the API is a once-per-project job, so line 3 belongs in the admin's steps. Line 2 stays, because each person points gcloud at the project.

**Line 4.** The principal is missing its prefix. For a person, write `user:` followed by the email address. Developers who aren't allowed to change the project's Identity and Access Management (IAM) policy need an admin to run this command for them.

**Missing.** Nothing here covers enabling models. In Model Garden, the console area with one card per model, someone opens each Claude model's card and clicks Enable. That person must have Consumer Procurement Entitlement Manager (`roles/consumerprocurement.entitlementManager`).

The revised per-person script:

```bash
gcloud auth login
gcloud config set project YOUR-PROJECT-ID
gcloud projects add-iam-policy-binding PROJECT_ID --member=user:you@example.com --role=roles/aiplatform.user
gcloud auth application-default login
```

Replace both `YOUR-PROJECT-ID` and `PROJECT_ID` with the project ID.